Parents using a bedtime-story generator want to start reading aloud right away, but the C# app shows nothing until Claude has finished the last line. The developer would like to handle the story piece by piece.

`client.Messages.CreateStreaming` in the Anthropic C# SDK delivers the response as a stream of chunks, each of which can be processed the moment it arrives. Its argument is a `MessageCreateParams`, the same type that a non-streaming call uses. What it returns is an `IAsyncEnumerable`, consumed with `await foreach`:

```csharp
using System;
using Anthropic;
using Anthropic.Models.Messages;

AnthropicClient client = new();

MessageCreateParams parameters = new()
{
    MaxTokens = 1024,
    Messages = [new UserMessageParam { Content = "Tell a bedtime story about a sleepy otter." }],
    Model = Model.ClaudeOpus5_6,
};

await foreach (var message in client.Messages.CreateStreaming(parameters))
{
    Console.WriteLine(message);
}
```

The loop body runs once per chunk, so that is where the story app puts its display logic.